Last month a developer at a sneaker-resale marketplace enabled logging of Anthropic staff access for the listing-writer workspace. Now a second workspace, for a shipping-status bot, has been created, and the launch checklist marks that logging as "already done for the company."

The checkmark is premature. The marketplace uses Enterprise Frontier Safeguards (EFS, in beta) on Claude Platform on AWS, and the logging feature is Access Transparency, which records access to your data by Anthropic personnel for everything the feature covers. On this platform it turns on for one workspace at a time, so the listing writer's setting says nothing about the shipping bot. The checklist needs a separate line for every workspace. It should also allow for the delay: recording begins within 2 hours after Access Transparency turns on.